**My retry with `"drop_block"` works from my laptop but fails from our servers with the same "bound to a different conversation" 400. Is the Claude API ignoring me?**

The API isn't receiving the setting. A repeat of that error after you set `thinking.block_binding.prefix_mismatch_behavior` to `"drop_block"` means the setting never arrived. Read the end of the message for this sentence, which is added when a request has no beta header:

```text
That setting requires the `thinking-binding-controls-2026-08-01` value in the `anthropic-beta` header.
```

If it's still there, the header didn't reach the API, and a proxy or library between your servers and Claude might have removed it. A different error that ends `block_binding: Extra inputs are not permitted` points to the same missing header, or to thinking being off.